An equity research associate wants to know exactly what goes above and below the line in each valuation ratio on her peer sheet. The comps-analysis skill in the market-researcher plugin of Anthropic's financial-services GitHub repository spells out the formulas Claude uses. Three core multiples are always included, and two optional ones are added if the data is available. LTM stands for last twelve months, FCF for free cash flow, and EV for Enterprise Value.

```excel
// Core multiples - always include these
EV/Revenue: =[Enterprise Value]/[LTM Revenue]
EV/EBITDA: =[Enterprise Value]/[LTM EBITDA]
P/E Ratio: =[Market Cap]/[Net Income]

// Optional multiples - include if data available
FCF Yield: =[LTM FCF]/[Market Cap]
PEG Ratio: =[P/E]/[Growth Rate %]
```

Both EV multiples divide Enterprise Value by an LTM figure. The P/E Ratio divides Market Cap by Net Income, FCF Yield puts Market Cap in the denominator, and the PEG Ratio divides P/E by the growth rate in percent.